Out of habit from writing her own tools, a developer at a sign shop drafts a definition with a name, a screen width and a screen height. She wants Claude Sonnet 5.6 to queue jobs in the desktop program that drives the vinyl cutter.

The current request shape for computer use on the Claude API needs less than she wrote. It is the computer toolset, a bundle of member tools such as `screenshot` and `left_click`, declared with a single entry:

```json
"tools": [{"type": "computer_toolset_20260801"}]
```

That entry carries no `name` and no display dimensions. The toolset is generally available (GA), so she sends no beta header either. The fields `name: "computer"`, `display_width_px` and `display_height_px` belong to the earlier `computer_20251124` tool, which Claude Sonnet 5.6 rejects with a 400. Support for the toolset depends on the model and platform.